**Q: How do I get per-user permissions on an MCP server that sits behind a Claude Platform MCP tunnel? I figured the tunnel token covered that.**

Use OAuth on the MCP server itself. With MCP tunnels, which are in research preview on Claude Platform, the tunnel provides authentication at the transport level. Requiring OAuth on the upstream MCP server, meaning the server the tunnel leads to, is what allows user-level authorization at the data layer.

OAuth also gives you defense in depth, since it is a second check layered over the tunnel's transport authentication. The recommendation covers every upstream MCP server, not only the ones where you want per-user rules. Configure each one to require OAuth as the MCP authorization spec describes: https://modelcontextprotocol.io/specification/2025-11-25/basic/authorization.